**Preventing a tool from running twice in Managed Agents**

Running a tool call a single time takes two writes to storage that persists beyond the client process. The first saves the event ID of the call ahead of execution; the second saves the call's result ahead of sending it. Claude Managed Agents clients need this when async tools are enabled, because one call can be listed in several idle events, and being listed does not mean that the call has yet to be started.